**Finding your environment in metrics, token claims, and API fields**

When you look for a Claude Code self-hosted environment (a named group of your runners, in public beta for Team and Enterprise organizations) in a metric name, a token claim, or an API field, it appears under a different word. In those places the environment is written `pool`, and its ID is written `pool_id`. Command-line flags are a separate case, since the `pool` flag names are deprecated.